Dynamic filtering is turned on by default when the new web search and web fetch tools, released on February 17, 2026, are used with Claude Sonnet 4.6 and Claude Opus 4.6 on the Claude API. The feature has Claude filter search results with code before loading them into context. Anthropic said that for complex web search queries, such as sifting through technical documentation or verifying citations, users can expect improvements similar to those on its BrowseComp and DeepsearchQA benchmarks.